**Q: Our `claude -p` jobs and self-hosted runner sessions won't start since we upgraded. Where do I look?**

Check any Claude Code settings file that turns on the sandbox. Version 2.1.359, released January 5, 2027, included a breaking change for three kinds of session: self-hosted sessions, `claude -p` sessions and Agent SDK sessions. For these, some mistakes in a settings file that turns on the sandbox now stop the session from starting. The change covered some mistakes rather than every one, and it concerned files that enable the sandbox.

The fix has two steps. First correct the mistake in the settings file. Then restart any runners you operate.